**Q: Zapier for Customer Support: can it pull customer info from outside the ticket?**

It can, from three systems named in its Claude marketplace listing. For a customer's subscription, the plugin looks in Recharge. For a shipment, it looks in ShipStation. For an account, it looks in Vitally. As an illustration, a ticket asking where an order is would call for the ShipStation shipment, while a question about a subscription would call for the Recharge record. These lookups sit alongside the queue work that Zapier for Customer Support does in Zendesk, Freshdesk, Help Scout, Intercom and Front.